**`client.setAudioParams` in the Zoom plugin's RTMS examples**

`client.setAudioParams` configures the audio that an `@zoom/rtms` client delivers, and its fields take numeric codes. In the Zoom plugin's external transcription examples (anthropics/knowledge-work-plugins), `codec: 1` selects L16 (PCM), `sampleRate: 1` selects 16kHz and `channel: 1` selects mono. The Deepgram example adds a fourth field, `dataOpt: 1`, which asks for the mixed stream; the AssemblyAI and Whisper examples omit it.

```javascript
client.setAudioParams({
  codec: 1,          // L16 (PCM)
  sampleRate: 1,     // 16kHz
  channel: 1,        // Mono
  dataOpt: 1         // Mixed stream
});
```